Marisol coordinates volunteers for a food bank. Her shift schedule lives in a long email thread, and nobody can tell which Saturdays still need drivers. She wants one interactive page that the whole team can look at, but she has never built a web page.

A custom artifact in Claude fits this job. A custom artifact is an interactive page, such as a tracker, a quiz, a planner or an intake form, that Claude builds from scratch for one person's request. Marisol describes the shift planner in a conversation, and Claude builds a working first version that opens beside the chat. The artifact has its own link, so she can share it with her team and they can work in it together. If the planner should keep what volunteers type in, that saving of entries needs a paid plan.